**What does the setup code look like for reattaching to a Claude Managed Agents session in Go? I already have the session.**

Using the Go SDK's beta API, open the stream, then walk the history and store each event ID in a set:

```go
stream := client.Beta.Sessions.Events.StreamEvents(ctx, session.ID, anthropic.BetaSessionEventStreamParams{})
defer stream.Close()

seenEventIDs := map[string]struct{}{}
history := client.Beta.Sessions.Events.ListAutoPaging(ctx, session.ID, anthropic.BetaSessionEventListParams{})
for history.Next() {
    seenEventIDs[history.Current().ID] = struct{}{}
}
if err := history.Err(); err != nil {
    panic(err)
}
```

`ListAutoPaging` returns an iterator that handles pagination, so `history.Next()` advances through the past events and `history.Current()` returns each one. Check `history.Err()` once the loop ends. The `map[string]struct{}` then lets you skip known events when you read from `stream`.